**Q: How do you tell a real extension for advanced students from extra work?**

Anthropic's `k12-lesson-differentiation` skill applies an above-level extension quality test in its ELA rule R7. Every extension must answer one question: "what new thinking does this require that the at-level student isn't already doing?" If no new thinking can be named, the extension is cosmetic and should not ship.

Three kinds of extension are rejected: more of the same work, a swap of notation or vocabulary only, and a restatement. Quantity is not a goal either. When only one meaningful extension fits the lesson, the rule says to include only that one.